**Where does the group ID go when listing RBAC group members?**

*Question:* New to this. To list the members of an RBAC group with the Claude API, do I send the group as a query string or in a body?

*Answer:* Neither. The group is identified in the URL path. The beta List RBAC Group Members endpoint has a single path parameter, `rbac_group_id`, a string holding the ID of the RBAC Group whose members you want. For a group with the ID `rbac_group_012rppKaSVsmTo6NqRDXQXNF`, the request line is:

```
GET /v1/organizations/rbac_groups/rbac_group_012rppKaSVsmTo6NqRDXQXNF/members
```

The query string is used for `limit` and `page`, which control paging. This call is part of the RBAC Groups API, which only Claude Enterprise organizations can use.